Priya has been printing status lines with hand-made dashes and asterisks to fake a small dashboard for her team's Claude Code sessions. She wants something that looks like part of the tool.

A Claude Code mod can draw this for her. A mod builds its interface from elements: text, boxes, buttons and fields, plus a few elements that format content for you, such as Markdown, code and diffs. Priya chooses the element that matches what she wants on screen and returns it from her mod's `ui.render` handler, written in JavaScript:

```javascript
on('ui.render', { component: 'Pane' }, async ($, e, next) => {
  if (e.requestId !== 'gallery') return next(e)
  const { Text } = $.ui.resolve(e)
  return Text({ children: ['Plain text'] })
})
```

Here `gallery` is the `id` of the pane her mod opened. A pane is the area that holds the mod's drawing.